Sending `Mcp-Param-*` headers does not always require an earlier `tools/list` call. A Model Context Protocol (MCP) client on the Streamable HTTP transport needs the tool's `inputSchema` to know which arguments to mirror into those headers, and that schema can come from elsewhere, such as configuration or an earlier session. If the server rejects the resulting headers as missing or mismatched, the client SHOULD refresh through `tools/list` and retry. SEP-2243 (created 2026-02-04, Final, kept as a historical record) permits this optional approach and describes it as pre-loading tool definitions.